A touring circus splits its back-office staff into one crew per show. Its developer's script can already invite and remove people in Claude Enterprise, but the same key cannot create a crew for the new production or put anyone in it.

Groups have their own Admin API scopes, apart from `read:members` and `write:members`. On an Enterprise Admin API key, `write:rbac_groups` creates, renames, and deletes groups, and adds and removes group members. `read:rbac_groups` reads groups and who is in them. A script that compares the crew roster with current membership before changing it needs both, since the write scope doesn't cover read endpoints.

These scopes can reach beyond the organization where the key was created, because groups belong to the parent organization, which can hold several linked organizations. The primary owner has to select them; an organization owner cannot.